To find things later, a developer of a hiking-trail mapping app drops a tag like "elevfix" into all his work with Claude. The trick finds his chats and project files but never his Cowork sessions that ran in the cloud.

The split comes from how search works on Claude Enterprise with CMEK, the customer-managed encryption key his company supplies for its data. Chats and project files are indexed under that key if they were added or updated after it took effect, up to a day after it was added. Cowork sessions in the cloud, including cloud runs of scheduled tasks, aren't indexed and match by title only.

So his tag is found in a cloud Cowork session only if it's in the title. Indexed items have their own caveat: content added on the key's first day, or between an earlier setup and December 10, 2026, might be missing until updated.